**Looking up companies, industry events and programs while planning a career with Claude**

A career plan often depends on small, current facts: a detail about a company the person wants to join, a recent event in the industry, or a program that could build a missing skill. Claude's feature for these quick, specific questions is Web Search. Where a toggle for it exists, the user should make sure it is on. The new Claude experience removes that toggle, and Claude goes to the web on its own when a search would be useful.